**How do I test every Claude workspace that depends on one particular encryption key?**

It takes three steps:

1. List your organization's workspaces with `include_default=true`.
2. Keep the ones whose `external_key_id` equals the ID of the customer-managed encryption key (CMEK). If you're reacting to an `external_key.failed` or `external_key.recovered` event from organization webhooks (beta), that ID is in `data.id`.
3. Send a Messages API request in each of those workspaces, using an API key that can act in that workspace.

The per-workspace requests matter because the Admin API's key validation tests one workspace at most, and the webhook event names none. A `cmek_key_disabled`, `cmek_key_network_blocked`, or `cmek_key_unreachable` error shows a problem for that workspace.